**Claude Sonnet 3.7 and Claude Sonnet 4.0 at CRED: a comparison**

Two model releases marked inflection points in the adoption of Claude at CRED, the Indian fintech platform. CRED's engineers needed shorter development cycles without lowering the quality standards essential for financial services, and they wanted an agentic coding solution that reached from solution discovery and design to implementation and testing. Anthropic's customer story on CRED describes what each release contributed.

| | Claude Sonnet 3.7 | Claude Sonnet 4.0 |
|---|---|---|
| Place in CRED's adoption | First inflection point | Second inflection point |
| Improvement described | Significantly better instruction handling and reasoning capabilities | Enhanced ability to follow instructions and act with precision |
| Effect at CRED | Helped drive adoption across the development team | Delivered the performance CRED needed |

The CRED team said of the later model: "With Claude Sonnet 4.0's enhanced ability to follow instructions and act with precision, we've seen both broader adoption and deeper usage."

The story attributes two further strengths to Claude Sonnet 4. Its ability to break complex problems into actionable steps proved essential for CRED's workflows. It also outperformed other models in iterative development workflows, particularly the Build-Test-Fix loop, which gave greater accuracy and reliability. The story calls those factors critical for a fintech platform handling sensitive financial data.

CRED's test coverage figure is tied to the later model as well. Using Claude Code, Anthropic's command line coding tool, powered by Sonnet 4.0, CRED raised test coverage across existing codebases by 10%. The team also reported that execution speed improved by 2x, and better solution documentation led to more reliable commits.